**Q: I'm new to OAuth and building an Android app that signs in with Zoom. How do I create the random secret string that PKCE starts with?**

That string is the code verifier. PKCE (Proof Key for Code Exchange) is an OAuth 2.0 extension for public clients, such as mobile apps, that cannot safely store a client secret. The PKCE guide in the Zoom plugin's OAuth skill, a partner-built plugin in Anthropic's knowledge-work-plugins GitHub repository, generates the verifier in Kotlin from 32 random bytes. It fills the array using `java.security.SecureRandom`, then encodes it with `android.util.Base64` and the flags `URL_SAFE`, `NO_WRAP` and `NO_PADDING`:

```kotlin
import java.security.SecureRandom
import android.util.Base64

val bytes = ByteArray(32)
SecureRandom().nextBytes(bytes)
val verifier = Base64.encodeToString(bytes,
    Base64.URL_SAFE or Base64.NO_WRAP or Base64.NO_PADDING)
```